A data scientist who belongs to both the analytics and infrastructure groups says her Claude Code configuration changed overnight. Her administrator wants to know whether someone rearranged which groups get which configuration.

Claude Code group-based managed settings rely on an assignment list. It is a ranked mapping of user groups to settings profiles, plus an optional catch-all profile for users who are in no listed group. When the list is replaced, the Claude Compliance API records `org_claude_code_managed_settings_assignments_updated`.

The administrator queries the activities endpoint for that type:

```http
GET /v1/compliance/activities?activity_types[]=org_claude_code_managed_settings_assignments_updated
```

A returned activity means the organization's assignment list, which covers both the ranked mapping and any catch-all profile, was replaced. The list belongs to the group-based serving mode, the alternative to one organization-wide settings document.